Alerts are one of the things an AI agent can query and manage in the Rootly incident management platform, and several tool names refer to them. Routing appears in `create_alert_route` and `create_alert_routing_rule`. Events, groups, urgency and sources appear in `create_alert_event`, `create_alert_group`, `create_alert_urgency` and `create_alerts_source`. The two shortest names are `create_alert` and `attach_alert`. All eight belong to the Rootly MCP server and are shown on the Rootly connector's page in the Claude marketplace.